**Q: I assumed Claude has to call `list_tabs` after every click to notice tab changes. That seems like a lot of extra round trips. Is there a shortcut?**

That extra call isn't needed. In the browser use tool (`browser_toolset_20260801`), an action result such as a click's can hold text plus a `browser_state` block, your application's inventory of open tabs. The API then adds a blank line and a `Tab Context` footer to the text, so Claude gets the updated tab picture right there:

```text
Tab Context:
- Executed on tab_id: tab-1
- Available tabs:
  • tab_id tab-1: "Documentation" (https://example.com/docs)
  • tab_id tab-2: "Pricing" (https://example.com/pricing)
```

One difference from `list_tabs` output: the footer never tags a tab with `(current)`. A `zoom` result doesn't get the footer, nor does an empty `tabs` list on a call without `tab_id`.